"Application submitted, please switch us over." A customer of a meeting-notes app built on Claude sends this message with a screenshot. Anthropic had told the app's company that its end customers apply for zero data retention (ZDR) from the enrollment link to the Verification Portal, and this customer has just done so. The developer is about to flip the customer's setting.

A submitted application isn't the signal to act on. Before a platform gives ZDR to an end customer who applied for it, the platform should check that the customer's data retention exemption is `active`. ZDR has its own conditions and its own status field. A linked user profile isn't the signal either, since linking approves nothing by itself.

The developer should check the exemption first and give the customer ZDR only once it is `active`.